Judging a Retrieval Augmented Generation (RAG) system on "vibes" is what Anthropic set out to move past in its Claude Cookbook guide of July 2, 2024. Its alternative is to measure how the retrieval pipeline performs and, independently, how the whole system performs end to end. These two independent measurements form the guide's evaluation suite.